**Claude Code setups that work but lack BAA coverage**

Certain ways of running Claude Code remain available to a Claude Enterprise organization while sitting outside Anthropic's Business Associate Agreement (BAA). Working inside an editor is one, through the VS Code extension or the JetBrains extension. Redirecting traffic is another, by way of a custom base URL or an LLM gateway. Going through a cloud provider is the third, which covers Claude Code on Microsoft Foundry, Amazon Bedrock and Google Cloud's Agent Platform.